An integration that pulls Claude spending data from `usage_report`, `cost_report`, `user_usage_report`, or `user_cost_report` in the Claude Enterprise Analytics API is still supported, and so is one built on the Usage and Cost API. Since October 29, 2026, however, Anthropic classifies all of them as legacy APIs. That date is also when the beta Usage and Cost Analytics API launched, and a migration guide exists for each of the two kinds of older integration.